`async_tools` is a body parameter of Update Deployment (`POST /v1/deployments/{deployment_id}`), a beta Claude API endpoint for Claude Managed Agents. It determines whether the agent in future sessions can keep working and respond to messages while its tool calls run. A change applies from the next run. With `enabled`, the request gets a 400 error if a model that the agent can use does not support async tools. Omit the parameter to preserve the current setting; it cannot be null. A deployment object with the feature off shows:

```json
"async_tools": {"type": "disabled"}
```